A PHP page at a university's research office lists who holds which role in the Claude organization. Chiara, the developer responsible, sees that the field she prints as each role's label is now flagged as deprecated.

That flag dates from version 0.55.0 of the Anthropic PHP SDK, released on 2026-10-06, which added `display_name` to RBAC roles and deprecated `name`. RBAC means role-based access control. Chiara's fix is to read `display_name` wherever the page currently reads a role's `name`.

A later release gives her more to work with. Version 1.9.0, published on 2026-11-16, added `source` and error codes to the RBAC Role read endpoints. With 1.9.0 or later installed, the page can show each role's `source` next to its `display_name`, and it can use the error codes when reading a role fails.